**Claude Mythos and the advisor tool: Google Cloud yes, AWS no**

Claude Mythos 5.2, Claude Mythos 5.1 and Claude Mythos 5 all appear among the advisor tool's models on Claude Models on Google Cloud (Anthropic managed), through the Messages API in beta. The advisor tool lets an executor model request strategic guidance from a higher-intelligence model mid-generation. Claude Platform on AWS differs on this family: its advisor tool lists, for the Messages API and for Managed Agents, contain no Mythos model.